The NIH/FDA clinical trial protocol template in Anthropic's anthropics/healthcare repository gives a non-exhaustive list of source data, meaning the original records needed to reconstruct and evaluate a trial. It names hospital records, clinical and office charts, laboratory notes, memoranda, participants' memory aids or evaluation checklists, pharmacy dispensing records, audio recordings of counseling sessions and recorded data from automated instruments. It continues with copies or transcriptions certified after verification as accurate and complete, microfiches, photographic negatives, microfilm or magnetic media, x-rays, and participant files and records kept at the pharmacy, laboratories and medico-technical departments involved in the trial.